`display_name` is the one argument that every `anthropic_beta_vault` resource must set in the Anthropic Terraform provider (public beta). It is a String holding the human-readable name of the vault, a store of credentials that agents use during sessions. The name must be 1-255 characters long. No other argument is listed as required.

```terraform
resource "anthropic_beta_vault" "example_beta_vault" {
  display_name = "Example vault"
}
```